**Does any cloud provider list Claude Mythos Preview for compaction with a kept tail?**

None does. Keep-tail compaction, the Messages API beta (`compact-2026-09-04`) that puts your recent turns word for word after a summary of the older ones, lists Claude Mythos Preview on the Claude API alone. It is absent from Amazon Bedrock, Amazon Bedrock (bedrock-runtime), Claude Platform on AWS, Claude Models on Google Cloud (Google managed), and Microsoft Foundry under either Anthropic or Azure hosting. Other Mythos models have wider reach. Claude Mythos 5.1, for instance, is supported on Amazon Bedrock, bedrock-runtime, Google Cloud and Anthropic-hosted Foundry, though not on Claude Platform on AWS or Azure-hosted Foundry. If you need Mythos Preview specifically with this feature, call the Claude API.